The C++/CLI Wrapper Patterns guide is an 8-pattern guide for wrapping any native C++ library for .NET. It comes with the Zoom plugin's video-sdk/windows skill, inside `examples/dotnet-winforms/README.md`. Pattern 1 covers the basic wrapper structure, meaning project setup and class layout. Pattern 3 uses `gcroot` for native-to-managed callbacks. Pattern 4 handles cleanup with a destructor plus a finalizer (`IDisposable`). The skill also links a Common Errors entry for troubleshooting wrappers.